**Does the self-hosted Claude Managed Agents console need its own identity provider app? And does the order of `audiences` in the issuer entry matter?**

It needs no separate application, and the order does matter. The console, which is the webpage your self-hosted Claude Managed Agents server serves, signs people in through the identity provider application that you registered for the terminal login (the login developers use from a terminal).

The console checks each token against the first entry of `audiences` in the issuer entry of your single sign-on setup. List the terminal-login application's audience first. If your issuer entry has several audiences, confirm that this application's audience is at the top of the list before you test console sign-in.